**Which action, and on which file? Reading Claude's arguments in Python**

Before touching the disk, an application needs two answers from Claude's request: the operation and its target. A `tool_use` block whose input is `{"command": "view", "path": "src/"}` supplies both. Python code retrieves them as shown below, with `""` standing in for a missing key, and then branches with `match command:` so that the right file operation runs.

```python
input_params = tool_call.input
command = input_params.get("command", "")
file_path = input_params.get("path", "")
```

Here `tool_call` is the block itself, issued for `str_replace_based_edit_tool`, the text editor tool of the Claude API.